Nothing looked broken in a car-rental agency's damage-report summarizer: requests to the Claude API succeeded all month. Then someone noticed an old key still defined in a CI secret and wondered whether the new short-lived sign-in had ever been used.

The doubt is reasonable. Workload Identity Federation (WIF) replaces static keys with tokens exchanged from your identity provider's JWT, but `ANTHROPIC_API_KEY` ranks above the federation tiers in the Anthropic SDK's credential order. A key left in a container environment, CI secret or shell profile overrides federation silently.

To find out, run the CLI command from inside the workload itself:

```bash
ant auth status
```

It reports which credential source won. SDK debug logs are another way to check. If the key is the winner, unset `ANTHROPIC_API_KEY` everywhere that workload runs and repeat the command.